**Q: Someone else wrote our KMS key policy. How do I tell it was written for the right Claude organization?**

Compare it with the value Claude shows you. When you add a customer-managed encryption key (CMEK) on Claude Platform or Claude Enterprise, the dialog displays an **Organization ID for the key policy**. Confirm that the AWS KMS key policy contains this ID before you paste the ARN and click **Add**. It belongs in this condition, in place of `<ORGANIZATION_UUID>`:

```json
"Condition": {
  "StringEquals": {
    "kms:EncryptionContext:anthropic:org_uuid": ["<ORGANIZATION_UUID>"]
  }
}
```

The value is the UUID without the `org_` prefix. Keep the condition in the policy, because verification fails without it.